**Q: I just inherited agent security at my company. Where does Anthropic's CISO guide suggest starting?**

Deputy CISO Jason Clinton's guide to agentic AI offers three starting points. First, pick the use case with the most internal pressure and run it through the guide's four risk questions, aiming to find the conditions under which you would approve it, not to produce a verdict. Second, take the seven requirements (identity from your identity provider or IdP, connector allowlists, per-tool approval, sandboxed execution, egress allowlisting, telemetry to your SIEM security-monitoring system, and an org-wide off switch) to the teams and vendors building agents whom you already pay. Ask your IdP, SIEM and agent vendors which they can show working in your stack today. Third, decide your trust boundary by writing down what counts as untrusted content in your environment.